Replacing a Claude Tag channel in Terraform means editing the `anthropic_beta_claude_tag_slack_channel` block across three applies:

| Apply | Edit |
| --- | --- |
| 1 | `deletion_protection = false`, and `enabled = false` when Claude is on in the old channel |
| 2 | The new channel's IDs go in `slack` |
| 3 | `deletion_protection = true`, with the `enabled` value the new channel needs |

Apply 2 removes the old channel irreversibly. If apply 1 included `enabled = false`, Claude stays off in the new channel from apply 2 until apply 3. The Claude Tag API is in beta for Claude Enterprise organizations only.